The `status` field describes the state of a Compliance API remote session (Claude Enterprise only) as `pending`, `active`, `paused`, `archived` or `failed`. While provisioning is under way, the value is `pending` and no transcript exists, so `GET /v1/compliance/apps/sessions/remote/{session_id}/messages` returns 404 until provisioning completes. A session that has been deleted is never returned.